**`active`: the value that lets EFS onboarding go on**

Getting a `uprof_` ID back does not mean that an end customer's user profile is ready for Enterprise Frontier Safeguards (EFS). Anthropic has to approve the profile, and a platform serving Claude through Amazon Bedrock waits for that before the next step, creating the Bedrock project. Approval shows as `active` on the retrieved profile. The field to read is `programs.efs.status`, or `Programs.Efs.Status` in C# and Go. This Python code prints the profile's programs:

```python
import anthropic

client = anthropic.Anthropic()

profile = client.user_profiles.retrieve("uprof_011CZkZCu8hGbp5mYRQgUmz9")

print(profile.programs)
```